Short briefs go in and long lesson plans come out, so generated text dominates the bill of a curriculum-writing tool for music teachers. The developer projects 10 million output tokens per term and needs a figure for each way of running the job.

Claude Fable 5.2 and Claude Mythos 5.2 price output tokens identically, in USD per million tokens: $40 at the standard rate, $20 with batch processing, and $80 with fast mode. The standard output price on Claude Fable 5.1 and Claude Mythos 5.1 is $50.

Ten million output tokens therefore cost $400 on Claude Fable 5.2 at the standard rate, against $500 on Claude Fable 5.1. The batch figure is $200 and the fast mode figure is $800. Fast mode is for Messages API requests on the platforms that offer it. Input tokens are billed separately.